Editors at a news publisher keep seeing their house-style plugin change mid-shift, because each nightly upload from the build pipeline reaches them right away. The developer wants uploads to continue while editors stay on today's build.

A pin does this in the Claude Enterprise Plugins API. A pinned plugin stores new uploads without serving them until someone chooses one. Every successful call to `POST /v1/organizations/plugins/{plugin_id}` pins the organization-owned plugin to the version given in `served_version_id`. Passing the version that is already served therefore pins an unpinned plugin, and later uploads stop being served automatically. The response shows `"served_version_pinned": true`.

The step is one-way: a pinned plugin cannot be unpinned through the API or in claude.ai. A rollback or promotion has the same effect, so the pipeline should plan on choosing each future version explicitly. The call needs the `write:plugins` scope.